**Our MCP server knows about a draft protocol version but we've deliberately chosen not to support it. Is that handled differently from a version string we've never seen?**

Both cases get the same treatment. SEP-2575 ("Make MCP Stateless", created 2025-06-18) says that a Model Context Protocol server receiving a request with a protocol version it does not implement MUST return a JSON-RPC error response. The rule covers versions unknown to the server and known versions it has chosen not to support, such as experimental or draft ones.

On the HTTP transport, the response status code MUST be `400 Bad Request`. The error itself MUST conform to the `UnsupportedProtocolVersionError` structure, which uses code `-32022` and lists the versions the server supports. The SEP has Final status as a historical record, and the current MCP specification is authoritative.